To apply Anthropic styling to slides, an Agent Skill (a folder of instructions, scripts and resources that an agent loads on demand) can keep the work in a script and have its documentation simply point to it. Anthropic's January 22, 2026 article on Agent Skills shows this pattern with `slide-decks.md`:

```markdown
## Anthropic Slide Decks
- Intro/outro slides
  - background color: `#141413`
  - foreground color: oat
- Section slides:
  - background color: `#da7857`
  - foreground color: `#141413`

Use the `./apply_template.py` script to update a pptx file in-place.
```

The referenced tool accepts one pptx path, prints its usage and exits otherwise, and iterates over the slides. Its path is `anthropic/brand_styling/apply_template.py`:

```python
# anthropic/brand_styling/apply_template.py
import sys
from pptx import Presentation

if len(sys.argv) != 2:
    print("USAGE: apply_template.py <pptx>")
    sys.exit(1)

prs = Presentation(sys.argv[1])
for slide in prs.slides:
    ...
```